`Anthropic::Errors::APIStatusError` is an error class in the Anthropic Ruby SDK with a `.type` field for classifying Claude API errors in code. After rescuing the error into a variable `e`, reading `e.type` yields a symbol. Two examples are `:rate_limit_error` and `:overloaded_error`, and other types exist as well.

```ruby
begin
  client.messages.create(
    model: :"claude-opus-5-6",
    max_tokens: 16000,
    messages: [{ role: "user", content: "What is the capital of France?" }]
  )
rescue Anthropic::Errors::APIStatusError => e
  puts e.type
end
```